# Troubleshooting: "The check didn't pass" when connecting a Claude Tag gateway

**Symptom.** In the **Connect a gateway** dialog on the Claude Tag **Federated agent access** page, you left **Run the check** selected, clicked **Run check and connect**, and got "The check didn't pass".

**State afterward.** Nothing was registered. The connection check is the console's test that your gateway performs the subject check, meaning it confirms that each identity token belongs to your organization. The test can run for up to a minute, so a wait of that length is normal.

**Causes to rule out.**

- *Reachability.* The gateway isn't reachable from the internet over HTTPS.
- *Root route.* The route at the address itself, with no path, doesn't answer an empty `POST` directly.
- *Subject check.* The check is missing, or it rejects the **Control subject**, a reserved test identity in your organization. A token from outside your organization must get 401 or 403, and a **Control subject** token must get 2xx. A gateway that lists exact subjects has to include the control subject in its list.

**If the gateway isn't on the internet yet.** Select **Skip the check**, fill in **Reason for skipping**, and click **Connect without the check**. The **Gateways** table then shows **Skipped** rather than **Passed** for that gateway, and your reason appears under **Details**.

**A different problem: the button is disabled.** **Run check and connect** becomes clickable only after you select **This gateway checks that each token's subject belongs to your organization**. That checkbox is a statement about your gateway. Select it only if subjects outside your organization are all rejected, whether by an explicit list, by subject prefix, or by the `tenant` claim.